Sometimes the usage data of a Claude API application shows prompt cache reads falling, and nothing obvious accounts for it. Since each missed read means the prefix is reprocessed and the first token takes longer, the cause is worth finding. The tool for this situation is cache diagnostics, which reveals what changed.